The on-call engineer for a property-maintenance chatbot wakes to two `503` alerts: one from looking up whether a landlord still pays for Claude usage, and one from disconnecting a different landlord. The runbook says to rerun both.

In Linked billing (Claude Platform OAuth, a Beta Service), that advice suits only the status check, `GET /v1/user_profiles/{id}`, which should be retried with backoff. A `503` from `POST /v1/user_profiles/{id}/unlink` means that only some connections might have ended. The engineer should send a revocation request to `auth.claude.com`, using the app's client authentication, for each `connection_id` stored before the failed request. That works at any time and leaves newer connections untouched.

Repeating the unlink with backoff works within a day, but it also ends any connection made since. After a day, a repeat can return `200` with an empty list while leftover connections keep OAuth tokens or billing access.